Two weeks into a new job at a design agency, Tomás needs background on a client. He knows a kickoff call took place before he arrived, and a colleague has the notes. He has linked Claude to his own note-taking account and wonders whether Claude can pull up that earlier call for him.

It depends on what his account can open. With the Meeting.ai connector from the Claude marketplace, Claude can see only the meeting notes that the user's Meeting.ai account can access. The connected account sets the limit, so linking it to Claude does not widen what is visible. If the kickoff notes are accessible from Tomás's Meeting.ai account, they are within Claude's reach. If his account cannot access them, Claude cannot see them either, and he needs access in Meeting.ai before asking Claude about that call.